Numbers stacked in a column, whether currency amounts, counts or table dates, get their own typeface on pages built by Anthropic's Small Business plugin: the monospace token `--font-mono`, combined with `font-variant-numeric: tabular-nums`. Running text that the owner reads as prose takes `--font-body`. Titles and section headers are the only place for the display face, `--font-display`, which is set at weight 600 with `text-wrap: balance` and kept out of body copy entirely. This three-way division of type roles comes from the plugin's shared guide, `small-business/shared/artifact-style.md`.